**From a terminal, how do I list Claude models with a beta turned on? I have `ant` 2.0.0.**

Run the list command under `beta:models` and pass the beta name with `--beta`:

```bash
ant beta:models list --beta "$BETA"
```

Version 2.0.0 of the `ant` CLI is the first to use Claude API version `2026-10-21`, and from that version the plain `ant models` commands don't take `--beta`. A note or alias that says `ant models list --beta "$BETA"` dates from before the change and no longer applies. The flag and its value stay as they were, so the edit is only the command group: `models` becomes `beta:models`. The SDKs made the matching change, moving beta headers for Models calls to their beta namespace, such as `client.beta.models` in Python.